Piet inherited an MCP server from a colleague and wants to trace what happens between someone picking the workshop agenda in Claude Code and the text reaching the message.

The agenda is an MCP resource, data the server offers at an address. When a person attaches it, Claude Code asks the MCP server for the resource at that address. The server runs the function registered for it, which here asks the booking system for the agenda. The server then replies with JSON holding three fields: `uri` for the address, `mimeType` for the format label, and `text` for the content.

```json
{
  "uri": "agenda://spring-workshop",
  "mimeType": "text/markdown",
  "text": "# Spring workshop, March 12\n\n- 9:00-10:00 Opening talk\n- 10:30-12:00 Design talk\n- 13:00-14:30 Planning talk\n"
}
```

This sequence repeats on every attachment.